So that company questions are not repeated across the legal plugins in Anthropic's claude-for-legal repository, the answers are stored in one shared file, `~/.claude/plugins/config/claude-for-legal/company-profile.md`. When it is absent, the questions are asked and the file is written per `references/company-profile-template.md` for the other plugins to read. When it is present, a user's confirmation of a one-line summary lets setup move past them. The law-student plugin performs this lookup in its `cold-start-interview` skill.